**Q: I've written plenty of YUV code. For Zoom's Linux Meeting SDK frames, can I skip stride handling and write each plane in one call?**

Yes, according to the Linux guide in the Zoom plugin for Claude. It states that raw video from the Zoom Meeting SDK for Linux arrives as `YUVRawDataI420` in YUV420 (I420) format, as contiguous planar data with no strides. Read the dimensions with `GetStreamWidth()` and `GetStreamHeight()`. The Y plane is width × height bytes, and the U and V planes are each (width/2) × (height/2) bytes. The guide's `onRawDataFrameReceived` writes them like this:

```cpp
int width = data->GetStreamWidth();
int height = data->GetStreamHeight();

outputFile.write(data->GetYBuffer(), width * height);
outputFile.write(data->GetUBuffer(), (width / 2) * (height / 2));
outputFile.write(data->GetVBuffer(), (width / 2) * (height / 2));
```